# How to page through every organization member with List Users

The Claude API's List Users endpoint, `GET /v1/organizations/users`, returns members in pages and uses cursor pagination. A cursor is the ID of an object that marks your position in the list.

**1. Choose a page size.** The `limit` query parameter is the number of items per page. Any value from `1` to `1000` is allowed, and a request that omits it gets `20`.

```bash
curl "https://api.anthropic.com/v1/organizations/users?limit=100" \
    -H 'anthropic-version: 2026-10-21' \
    -H "Authorization: Bearer $ANTHROPIC_API_KEY"
```

**2. Check `has_more`.** This boolean in the response says whether further results exist in the direction you are paging. When it is `false`, you have reached the end in that direction.

**3. Move forward.** The response field `last_id` is the final ID in the `data` array. Send it as `after_id`, and the endpoint returns the page immediately after that object. Here `$LAST_ID` holds the `last_id` from step 1:

```bash
curl "https://api.anthropic.com/v1/organizations/users?limit=100&after_id=$LAST_ID" \
    -H 'anthropic-version: 2026-10-21' \
    -H "Authorization: Bearer $ANTHROPIC_API_KEY"
```

**4. Repeat.** Continue with steps 2 and 3, taking a fresh `last_id` from each response, until `has_more` is `false`.

**To step backward,** use the other pair. The field `first_id` is the opening ID in `data`, and passing it as `before_id` returns the page immediately before that object.

Both `first_id` and `last_id` can be null, so test the value before placing it in the next URL.